**`/clear`, `/resume`, `/branch` and other actions that end a watch**

`/clear`, `/resume` and `/branch` each end a running watch in Claude Code. A watch is Claude's ongoing work on a pull request after `/ship`'s review or `/steward`. These session and checkout changes end it too:

- The session ends.
- You start another watch, or a `/loop` with a task.
- The session is in plan mode when Claude next checks the pull request.
- You check out another branch.
- You change git's settings, for example with `git push -u` or `git branch -u`.